Yuki, a data analyst supporting a sales team, prefers to see what data a tool holds before trusting its rankings. Her team has added Onfire, an AI revenue-intelligence platform for technical-buyer sales, to Claude, and she wants to know whether the connector exposes datasets, schema and account settings. The Onfire connector for Claude lists four dataset tools:

```
list_datasets
describe_dataset
query_datasets
download_dataset
```

It also includes six further tools:

```
describe_onfire_schema
get_tenant_settings
get_current_tenant
ask_onfire
load_onfire_guide
resolve_insights
```

Yuki writes down all ten names as Onfire spells them on its Claude marketplace listing, where they appear among the connector's tools together with its prospecting, enrichment and community tools such as ai_prospecting and search_community_messages.